**`dispatches in a row for fills by <mods>`**

An error in Claude Code that contains `dispatches in a row for fills by <mods>` concerns installed mods that fill the prompt box, which is where you type to Claude. The `<mods>` placeholder holds the names of the mods involved. To clear the error, change those mods so that they fill the prompt box at most eight times in a row.